Hana, a systems administrator, has copied her bot's secret token from the Discord Developer Portal and wants to know where Claude Code will store it and whether she can supply it another way.

With the Discord plugin for Claude Code, she passes the token to a command inside a session:

```
/discord:configure MTIz...
```

That command writes `DISCORD_BOT_TOKEN=...` to the file `~/.claude/channels/discord/.env`. Hana has two alternatives. She can write that file by hand, or she can set `DISCORD_BOT_TOKEN` in her shell environment. When both are present, the shell takes precedence. So if Hana has an old token set in her shell and saves a new one with `/discord:configure`, the value from the shell is the one that applies.